**StockPilot workshop: three setup errors and their fixes**

The StockPilot workshop (Code with Claude 2026, anthropics/cwc-workshops) lists fixes for three common setup errors. The message `error: agent 'starter' not deployed` means the deploy command must be run first. `FileNotFoundError: data/products.csv` means the seed command must be run. `anthropic.AuthenticationError` means `ANTHROPIC_API_KEY` is not set in `.env`.

```bash
uv run deploy starter   # for: agent 'starter' not deployed
uv run seed             # for: FileNotFoundError: data/products.csv
```